**I changed my start-subagent tool to return instantly. Is that the whole job?**

That is one part of three. Non-blocking delegation, where the Claude Fable 5.1 lead agent keeps working while subagents run, needs all of these:

1. **Immediate return.** The tool that starts a subagent comes back at once. You have this already.
2. **Later delivery.** Each subagent's result goes to the lead in a later `user` message, once it's ready.
3. **A wait tool.** The lead gets a separate tool it can call to wait for a result.

With the three in place, coding tasks finish in less time on average at similar quality, token usage, and cost. Claude Fable 5.1 still often waits, so not every run gets faster.